**Q: I operate a self-hosted Claude Managed Agents deployment. What should I expect to receive from the team that runs the authorization server before agents can trade grants for tokens?**

Expect four values from their administrator: the authorization server's exact issuer URL, its token endpoint, its scope names, and a client ID if they registered a client. They also owe you a statement about network trust. They should say whether any service on those ports, or on the MCP server's ports, trusts your deployment's network. An admin API is the typical example. This handoff is the final step of trusting a deployment for workload authorization grants, and it applies to Keycloak setups as well.